Turning a CSV into a written HTML report with charts is a task that one official Claude Managed Agents cookbook covers. The agent works with pandas and plotly, and the notebook shows four features along the way: the `packages` setting of an environment, mounting a file, streaming, and retrieving artifacts. For a founder who wants an agent to analyze data and report on it, the launch-your-agent skill's example bank names this cookbook, data_analyst_agent, as the reference.